Midway through fixing a booking bug for a kayak-tour operator, a developer discovers that the faulty date logic lives in a shared utilities repository the agent never received. He looks for a way to attach it to the session already in progress.

Claude Managed Agents, where GitHub access is in beta under the `managed-agents-2026-04-01` header, has no such operation. A repository mounted into a session's sandbox stays attached for the session's whole lifetime, and the set is decided at creation. Two things can be done to repositories on a running session: listing the repository resources, and rotating their authorization tokens. Adding the utilities repository, dropping one, or swapping one for another means creating a new session whose `resources` array contains a `github_repository` entry for every codebase the agent needs.